**I'm writing the parser for our Claude spend dashboard. I've typed the cost fields as dollar floats with two decimals. Good?**

Both assumptions need fixing. The cost endpoint of the Usage and Cost Analytics API (beta), `GET /v1/organizations/analytics/cost`, returns `amount` and `list_amount` as decimal strings, not JSON numbers. Their unit is cents, and they carry six decimal places.

```json
"cost": {
  "currency": "USD",
  "amount": "41280.000000",
  "list_amount": "51600.000000",
  "requests": null
}
```

Here `amount` is $412.80 USD and `list_amount` is $516.00 USD. Parse each string as a decimal and divide by 100 to show dollars. If you read the values as dollars directly, your dashboard will overstate spend a hundredfold.